**How often do Admin API keys made in claude.ai need renewing?**

*I inherited a nightly sync job for our Claude Enterprise organization. Its key came from a manager who was deprovisioned last spring, and I keep waiting for it to lapse.*

It won't lapse. An Admin API key created in claude.ai has no expiry, and its owner is the organization, not the person who created it. When your former manager was removed from the organization or deprovisioned through your identity provider, that ended the manager's own access and left the key running.

The same property carries a risk: the key's secret works for anyone who kept a copy. Create a replacement key, move the sync job to it, and then delete the old one.